Per-token prices show Claude Sonnet 5.6 at $2 per million input tokens and Claude Opus 5.6 at $4, but that is not the comparison to use when picking an agent's model. The recommended procedure begins with Claude Opus 5.6 for most workloads, then tests a lower effort level or a cheaper model (Claude Sonnet 5.6 or Claude Haiku 5.5) on the same work. The measure that settles the choice is cost per completed task.